**I noticed the Beautiful.ai connector has a "shared knowledge base." Can any user write notes into it?**

No. The Claude marketplace listing for Beautiful.ai MCP, the connector for the Beautiful.ai plugin, restricts authorship to Beautiful.ai staff admins and says the content is curated. Its exact statement is: "The connector's shared knowledge base is written only by Beautiful.ai staff admins and curated by our team." Ordinary users of the connector are therefore not among the authors, according to that listing. Among the connector's published tools, the one whose name refers to this knowledge is `list_shared_knowledge_notes`, which sits alongside other listing tools such as `list_themes` and `list_icons`.